A partner managing a client's budget has two questions for his team: can they look up costs for court records, and is there any tool that deals with how a case may turn out? The Bloomberg Law plugin for Claude lists tools on both subjects.

Cost is covered by two tools, one named for dockets and one for pleadings:

```
BLAW__docket_get_docket_cost
BLAW__docket_get_pleading_cost
```

Outcome prediction has a single tool:

```
BLAW__docket_get_outcome_prediction
```

These three are among the 17 tools on the Bloomberg Law marketplace listing, and each begins with BLAW__docket_get_. The team obtains them by choosing "Add to Claude" on that listing, which connects Claude to Bloomberg Law MCP.